**Top-level fields in the Archive Agent example response**

The Archive Agent endpoint of the Claude API (beta, `POST /v1/agents/{agent_id}/archive`) answers with a Managed Agents agent object. Its example 200 response has these top-level fields: `id`, `archived_at`, `created_at`, `description`, `execution_identity`, `mcp_servers`, `metadata`, `model`, `multiagent`, `name`, `skills`, `system`, `tools`, `type`, `updated_at` and `version`. The `id` in that example is `agent_011CZkYpogX7uDKUyvBTophP`.